Marco, a freelance developer, reads through the skills in the partner-built Zoom plugin from anthropics/knowledge-work-plugins. He wants to know when the one about tool-based design comes into play and how it is marked. The frontmatter of the design-mcp-workflow skill, the metadata block at the top of its SKILL.md file, contains these lines among others:

```yaml
name: design-mcp-workflow
user-invocable: false
```

So the skill is flagged with `user-invocable: false`. Its instructions say to use it when the user wants Claude, or another MCP-capable client, to interact with Zoom via tool calls instead of only deterministic API code. When Marco's customer asks for an assistant that acts on Zoom through tools rather than solely through fixed API code, that request is the case the skill describes.